**Routing guide: where each linked-account request goes**

Internal IT desks receive requests about cloud accounts linked to an Anthropic organization through Anthropic's Verification Portal. A linked account is an AWS account, a Google Cloud project, or an Azure subscription. This guide sends each request to the right place.

**"We chose the wrong use."** Route to Anthropic support. For an AWS account or Google Cloud project, **Internal use** is the right answer when the account provides assistants, coding help, or data analysis for the requester or their team. Certain access levels are available only under that answer, and support is needed to change it.

**"The status isn't Linked."** Route to the Linked cloud accounts troubleshooting page. A working link reads **Linked** on the account's page, and the troubleshooting page gives the fix for other statuses and for errors.

**"We linked so that we can send user profile IDs."** Route to the Anthropic account team with a list of the accounts or projects that were linked.

**"This account should sit under our other organization."** Route to the account team or Anthropic support. Nobody on your side can move it.

**"Disconnect this account."** Ask what the requester means, because two separate actions fit those words:

- *Remove Anthropic's verification access.* Your own side can do this whenever it likes. The link survives, and an AWS account or Google Cloud project can't be refreshed until the access is granted again.
- *End the link.* This is unlinking, and it goes to the account team or Anthropic support.